**Q: Which Managed Agents cookbook examples need GitHub access, and how much permission should the token have?**

Three parts of the Claude Managed Agents cookbooks, in the `managed_agents` directory of anthropics/claude-cookbooks, need `GITHUB_TOKEN` set on top of `ANTHROPIC_API_KEY`:

- the orchestrate-to-PR sidebar in `CMA_orchestrate_issue_to_pr.ipynb`, which shows how to swap the file mount for a `github_repository` resource against a real repo
- the vault-backed MCP example in `CMA_operate_in_production.ipynb`
- `CMA_use_skills_from_a_repo.ipynb`, where skills are discovered from a mounted repository's root `.claude/skills/` directory

The permission requirement is modest. A fine-grained personal access token (PAT) with read access to public repositories is enough for all three.